The Netlify Skills plugin for Claude Code is a bundle of 12 skill references, according to its marketplace listing. A skill reference here is a body of guidance on part of the Netlify platform that Claude loads when it is relevant. The listing calls the 12 references "factual, up-to-date" and says that together they cover the full Netlify ecosystem, from serverless functions to the AI Gateway.